**Writing a gateway in front of Bedrock. Can one header carry the EFS project ID for every API?**

It can't, so your gateway needs to branch on the API. With Enterprise Frontier Safeguards (EFS) on Amazon Bedrock, each end customer has their own Bedrock project, and its ID goes in a different place per API:

| API | Where the project ID goes |
| --- | --- |
| Messages | `anthropic-workspace-id` header |
| `InvokeModel` | `X-Amzn-Bedrock-ProjectIdentifier` header |
| `Converse` | `projectIdentifier` in the body |

Streaming versions match their non-streaming counterparts. If the gateway is built on an AWS SDK, pass the ID as `projectIdentifier`. Test each path carefully, because a request that names no project can be served without EFS and return no error.